When a self-serve Claude Enterprise organization pays from its bank account, the money moves because the organization sends it. Someone uses the bank's interface to initiate a transfer addressed to Anthropic's virtual bank account number (VBAN). Since the paying side starts the transaction, the method is described as push-based. This payment option, available alongside credit and debit cards on the Enterprise plan bought online, is ACH bank transfer.